The finance lead at a startup asks an engineer to stop an unattended nightly agent from running up costs. So far the engineer has been watching the bills and stopping things by hand.

Claude Managed Agents offers a spend ceiling through the `budget` parameter of the Update Deployment endpoint (`POST /v1/deployments/{deployment_id}`, beta header `managed-agents-2026-04-01`). It applies to future sessions of the deployment, the configured agent instance, and a new value fully replaces the old one. Omitting `budget` keeps the current ceiling, while `{"budget": null}` clears it, leaving sessions created afterwards uncapped.

One condition applies: the model of the deployment's agent must have a public list price, or the request is rejected. A multiagent roster is re-validated in full whenever a fire, a triggering of the deployment, copies the cap, and that check fails closed in the same way.